**A colleague told me that in Agent Battle the winner is whoever gets the most diamonds, and token usage only matters when there's a tie. Did they get that right?**

They did. *Agent Battle* is a 45-minute competition from Anthropic's Code with Claude workshops, stored in `agent-battle/` of anthropics/cwc-workshops. Competitors configure a Claude Managed Agent by choosing its system prompt, skills, MCP servers and model, and that agent drives a local game bot over MCP. The entry with the most diamonds wins. When entries tie, the one that used the fewest tokens takes it.